The link https://www-cdn.anthropic.com/c7822cdc35ad788ec87e14b3a9d45010f1f86c38.pdf has no model name in it, only a long string of hexadecimal characters and a `.pdf` extension, so it cannot be worked out from a model's name. Behind it is one document with detailed documentation of both Claude Sonnet 3.5 and Claude Haiku 3.5. This shared PDF is titled the Claude Haiku 3.5 and Sonnet 3.5 System Card.